Managing plugins while working in the Claude Code extension for VS Code happens in a dedicated dialog, and whatever you change there applies to the sessions open in that VS Code window. To bring the plugins dialog up, go to the prompt box and enter `/plugins`, spelled with a final "s".